Last year a weather-data company generated signing files for the connection between Claude Enterprise and its forecast MCP server. A developer standing up a second cluster now has two questions: should she generate fresh files, and when do the old ones run out?

The files are `ca.crt` and `ca.key`, the certificate authority (CA) from the MCP tunnel's "Your own CA" option. Reuse a CA already created for this option if two conditions hold: it is active on the tunnel, and the setup component hasn't refused it. Several clusters sharing one CA is such a case. She uses the existing files and skips both creating a CA and adding one to the tunnel.

A CA created for this option lasts 5 years. Replace it more than 90 days before it expires. After setup runs with a reused CA, she deletes her working copy of `ca.key`.